`PATCH /projects/{p}/datasets/{d}/tables/{t}` is the partial-update call for a table in the BigQuery REST API, with `{p}`, `{d}` and `{t}` as project, dataset and table. The endpoint reference in the bigquery-api skill (anthropics/claude-tag-plugins) gives adding columns as its example use: the request sends a superset schema, meaning one that contains the table's existing fields along with the new ones.

```
PATCH /projects/{p}/datasets/{d}/tables/{t}
```